# Worked example: answering a Zoom slash command with Claude

LLM integration, with models such as Claude or GPT, is one of the Chatbot API features listed in the Team Chat skill of the partner-built Zoom plugin (`build-zoom-team-chat-app`). This example traces one request through the pattern the skill recommends.

**Scenario.** A team has a Zoom chatbot with a custom slash command. Custom `/commands` trigger webhooks, so the app hears about each use. A user types the command followed by a question.

**What the app receives.** In the skill's chatbot lifecycle, the webhook receives a `bot_notification` event and the user's input arrives as `payload.cmd`. The app processes that command and then responds through `sendChatbotMessage()`.

**The handler.** Processing here means calling a language model:

```javascript
case 'bot_notification': {
  const { toJid, cmd, accountId } = payload;

  // 1. Call your LLM
  const llmResponse = await callClaude(cmd);

  // 2. Send response back
  await sendChatbotMessage(toJid, accountId, {
    body: [{ type: 'message', text: llmResponse }]
  });
}
```

**Reading the code.** Three values are pulled from the payload. `cmd` goes to `callClaude`, the helper that stands for the LLM call. `toJid` and `accountId` are passed to `sendChatbotMessage` as its first two arguments. The third argument holds a `body` array with one plain-text `message` component containing the model's answer.

**Extending it.** The reply above is text only, but the skill lists more that the Chatbot API offers: rich message cards with headers, images, fields, buttons and forms; interactive buttons that call back through webhooks; form submissions for gathering user input; and dropdown selects that pick a channel, a member or a date/time.